The Bash sandbox in Claude Code changed on macOS in version 2.1.323. Inside it, `lsof` and similar tools may show less about processes that a command did not start. The changelog words the effect as a possibility ("may show less") and limits it to macOS and to processes that the command did not itself launch. Claude Code is Anthropic's agentic coding tool for the terminal.